**Bringing Claude into a Slack thread**

An advisory team working in Slack can have a thread converted into follow-up tasks, get details pulled ahead of a review, or have items that need an advisor's call flagged in a channel. A team member does this by tagging @Claude in any thread, and Claude takes up the team's context. The reply is visible to everyone, while control over reachable tools belongs to admins. Anthropic calls the feature Claude Tag, and it is in beta.